**`user_...` IDs across the Compliance API**

The `user_...` IDs returned by List organization users in the Claude Compliance API are reusable in other queries. The Activity Feed accepts them in `actor_ids[]`. Retrieval of chats and messages and the remote session list accept them in `user_ids[]`. The local session list has no user filter, so local sessions are attributed by reading the `user.id` on each session object.